# Worked example: reading the last two responses of a regular tool-calling run

The Claude Cookbook guide on Programmatic Tool Calling, published November 24, 2025, includes a baseline: a Python agent built on the Claude API that uses regular tool calling, in which Claude asks for a tool and the result travels back through the model. The model was `claude-sonnet-4-6`, and the data came from a mock team expense API. The job covered the approved Q3 travel spending of eight engineers, ENG001 through ENG008.

**The second-to-last response.** Its stop reason, the value that records why a response ended, was `tool_use`. Claude was not finished. After a short text block it issued six tool use blocks, each calling `get_custom_budget` for one engineer, with input such as:

```json
{
  "user_id": "ENG001"
}
```

**The last response.** Here the stop reason was `end_turn`, and the content was one text block with no further tool requests. That block held the answer. Three of the eight engineers were reported as over the standard quarterly travel budget of $5,000:

| Engineer | Approved travel | Over by |
|---|---|---|
| Alice Chen (ENG001) | $6,753.62 | $1,753.62 |
| Carol White (ENG003) | $6,483.49 | $1,483.49 |
| Grace Taylor (ENG007) | $5,289.35 | $289.35 |

**The token count.** This final response alone took 52,533 input tokens and produced 992 output tokens, 53,525 in total. The imbalance comes from the raw expense records that the tools had returned earlier in the run. Those records had entered the context window, the text that the model reads on a request, so they were counted as input when Claude wrote its answer.